**Customer voices and Anthropic's voice in the Shortcut and Hex webinar on Claude Opus 4.6**

Anthropic's webinar "Building Products on Claude Opus 4.6 — A Customer Success Story with Shortcut and Hex" brings together two customer companies and Anthropic itself. The table shows who speaks for each.

| Organization | Speaker | Role |
|---|---|---|
| Hex | Olivia Koshy | Product Lead |
| Shortcut | Nico Christie | Co-Founder and Chief Product Officer |
| Anthropic | Carly Ryan | Applied AI |

**From Shortcut and Hex.** Anthropic's page for the webinar says that both companies go beyond code generation and use Claude Opus 4.6 for sophisticated non-coding work within their products. The two teams share lessons learned from building on the model in three parts: what surprised them, what didn't work at first, and which decisions unlocked the most value from Opus 4.6. They also describe their thinking on prompting strategy at scale.

**From Anthropic.** Anthropic's contribution includes a practical prompting guide for Claude Opus 4.6, offered to help builders get started with the model.

**Where the two sides meet.** Prompting is covered from both directions, through Anthropic's guide and through the two product teams' account of strategy at scale. The Q&A also brings the sides together: it features the two product builders and the Anthropic team member, whom Anthropic describes as working with Opus 4.6 every day.